# On-call runbook: less thinking than expected on Amazon Bedrock

**Scope.** Use this runbook for services that call Claude through the Messages API on Amazon Bedrock with adaptive thinking, the mode that lets Claude pick per request whether and how long to reason. The alert fires when responses carry little or no thinking.

**Check 1: is the model supported on this route?** Amazon Bedrock offers adaptive thinking on Claude Fable 5.1 and 5, Claude Mythos 5.1 and 5, Claude Opus 5.5, 5, 4.8 and 4.7, Claude Sonnet 5.5 and 5, and Claude Haiku 5.5. Amazon Bedrock (bedrock-runtime) is a separate route with a list of its own, so confirm which one the service uses.

**Check 2: did a deploy start forcing tools?** A request whose `tool_choice` forces a call gets a response that opens with that call and contains no thinking. This is expected behavior. Keep in mind that certain models refuse forced tool use altogether.

**Check 3: how long are the affected conversations?** On the models above, thinking per request tends to fall as the history grows. If the weak answers come from hard turns late in a conversation, steer those turns from the prompt by closing the user message with `Please think hard before responding.`

**Before merging a fix.** Replay one identical set of requests twice, once with the change and once without. Put four measurements side by side:

1. The share of requests on which Claude thinks
2. Output tokens
3. Latency
4. Answer quality

A missing thinking block on an easy factual question is normal, so judge the fix on the whole set.